An online bookstore keeps the eval results for its recommendation chatbot in a database filled by a nightly job. The developer assumes that using a ready-made eval report means rebuilding this pipeline around someone else's storage conventions.

The hillclimb report tooling asks for much less. It has two parts: an adapter, which reads the run data, and a renderer, which produces `report.html`. The only contract for an adapter is:

```
adapter.load(path) -> dict
```

It takes a path and returns a dict matching the hillclimb state schema (v2). The renderer has no opinion about where the data came from, so results that originated in the bookstore's database render like any others once they are in that shape.

She keeps the nightly job and writes a loader that returns the dict. The required top-level fields are `metrics`, `variants` (baseline first) and `examples`, and a minimal state with just those three renders fine.